Details about the host travel with every OpenTelemetry event that Cowork exports for a Team or Enterprise organization. A value such as `darwin` identifies the kind of operating system and appears in `os.type`, while the OS version string is in `os.version`. An architecture value such as `arm64` is found under `host.arch`. The login name from the operating system is stored in `process.owner`. These four fields are resource attributes.